Each time a player speaks, a text-adventure game slips a hidden note into the user turn with the hero's current health and inventory. One request later, a regular expression removes the tagged note so that stale numbers don't pile up. The game runs on Claude Fable 5.1, and its earlier reasoning keeps failing verification.

The inject-then-strip helper is the cause. With preserved thinking on the Claude API, the conversation ahead of a replayed `thinking` block must match what was originally sent. A per-turn text block that disappears on the next request reports `reminder_stripped` or `history_block_stripped` (kind `blocks_removed`); one added to a turn after the fact reports `block_inserted` (kind `blocks_inserted`). A block already sent has to stay, and new notes are appended, for example as a turn-scoped system message (`clear_at: "next_user_message"`, beta). On Claude Sonnet 5.5, such reminders shouldn't follow every tool result.